**Reading a response whose first block is a list of tools (Python, beta)**

Position is an unreliable way to find Claude's text in a Messages API response when an MCP connector server joined mid-conversation, which is a beta feature. Whenever the API fetches a server's tool list, it reports that list at the front of `content`, one block for every such server. Checking `block.type` in the Python SDK separates these from the answer. The type to look for is `mcp_tool_listing`:

```python
for block in response.content:
    match block.type:
        case "text":
            print(block.text)
        case "mcp_tool_listing":
            print(block.mcp_server_name, [tool.name for tool in block.tools])
```